Most of the people in Grace's adult-education class have barely touched an AI assistant. When she jumped between topics in her first session, they lost the thread and asked for something they could follow in order.

The linear approach to teaching the AI Fluency Framework, described in Claude Academy's course on teaching AI Fluency, fits this class. It moves step by step through the framework's four competencies in a fixed sequence: Delegation first, then Description, then Discernment, and finally Diligence. It works best for beginners who need structure and sequential building of skills, which describes Grace's learners. She could plan her remaining sessions so that each competency is taught after the one before it. The course points more experienced students toward its other approaches instead: non-linear, loop-based or focused.